The Activity Feed of Anthropic's Compliance API does not record comments saved with a Security posture attestation, and it carries no mark that a comment exists. Changing a comment takes a new save, which the feed records like any other save with the same value. Such a save has the `action` value `renewed`, though an activity created on or before October 23, 2026 (UTC) can show `changed`.